**`updated_at` moved on a group whose Claude Code managed settings nobody edited. Why?**

The field tracks two things. In an RBAC Group summary from `GET /v1/organizations/claude_code/managed_settings/rbac_groups`, `updated_at` is the RFC 3339 time of the latest change to either the group's settings or its position in the precedence order.

A group's position changes any time the number of groups ahead of it changes. If another group is placed above yours, for example, your group's position shifts and `updated_at` moves, though its own settings are untouched. A new timestamp alone therefore doesn't prove a settings edit. The endpoint belongs to the Claude Code Managed Settings API, which is in beta and available only to Claude Enterprise organizations.